**Handover letter: the spend report you are inheriting**

You now own the job that feeds our accounting team its monthly Claude numbers. Accounting uses them for cost reconciliation, which means lining up our internal records against what Anthropic bills.

The job talks to the Usage and Cost API, which consists of two endpoints: `/v1/organizations/usage_report/messages` for usage and `/v1/organizations/cost_report` for cost. The API is labeled legacy, but it is supported for Claude Console organizations such as ours. If someone asks you for a brand-new report, build it on the Usage and Cost Analytics API. That one is in beta and can group and filter by more dimensions. Anthropic also documents how to migrate an existing integration, should you decide to move this job.

Here is a quick way to confirm that your credential works. It fetches a week of usage in daily buckets:

```bash
curl "https://api.anthropic.com/v1/organizations/usage_report/messages?\
starting_at=2025-01-08T00:00:00Z&\
ending_at=2025-01-15T00:00:00Z&\
bucket_width=1d" \
  -H "anthropic-version: 2026-10-21" \
  -H "x-api-key: $ANTHROPIC_ADMIN_KEY"
```

Both endpoints are part of the Admin API, so they need Admin API credentials. You have three choices: a Console Admin API key (its prefix is `sk-ant-admin01-...`), an access token with the `org:admin` scope, or a personal or service account key scoped to the organization. With the third choice, the key can do what its user or service account is permitted to do.

One trap to avoid: don't borrow a key that is limited to one workspace. Workspace keys, and any other key scoped to a single workspace, don't work with these endpoints.